The communications toolkit, offered on Claude Academy's "Set up and govern Claude Code" page, is a set of ready-to-send message templates for a Claude Code rollout. It includes templates for three channels: Slack, Teams, and email. The templates cover every stage of the rollout.